**Worked example: checking exported events with `axt-verify events FILE`**

A team keeps exports of its Access Transparency events from the Compliance API Activity Feed on Claude Platform. It already schedules `axt-verify run`, Anthropic's verifier for the transparency log (beta), and now wants to check events from three months ago.

The scheduled job does not cover them, since `run` re-reads only a 7-day window. The `events` command fits, because it takes events you already hold, whether your own export or an auditor's sample:

```bash
axt-verify --org 25f6429a-3293-49bf-afed-cb312911554b events kept-export
```

Success proves that each event in `kept-export` is still committed in the log under the current checkpoint, the latest signed commitment to the log's entries. The command does not read the feed and leaves the state file alone. It thus says nothing about what the feed serves today. To learn whether an old event was removed from the feed or rewritten there, the team exports that range again and compares it with the kept copies. The new export can go through `events` too.

Next the team verifies an export made moments ago, and the command exits with status `3`. One event is pending: its index is beyond the latest published checkpoint, which is normal for a short time after an event appears. A scheduled `run` would record that event, settle it on a later run, and fail it only after 24 hours. `events FILE` has no later run to rely on, so it waits up to a minute for a covering checkpoint and then reports the event as not yet covered.

The team reruns the command later. Should the same event be reported as not yet covered on two runs at least a day apart, the team treats it as a verification failure and escalates as it would for exit status `1`.